Deleting a transcript is up to the developer in Claude Managed Agents (beta): it is kept until then, because sessions are stateful resources. A developer checking the data retention status of live response previews, the event deltas feature, will find it listed as not eligible for Zero Data Retention (ZDR). Self-hosted Managed Agents under Legacy ZDR form the sole exception.